Performance and risk attribution, as offered by the Omega Point connector for Claude, decomposes a portfolio's return and its risk along five dimensions: factor, sector, theme, macro and crowding. It covers three kinds of portfolio, namely long-only, long/short and market-neutral. Omega Point, an investment intelligence platform for hedge funds, asset managers and allocators, lists it among the analyses that users can request from Claude in plain language.